Finance teams, analysts and planners sometimes need fast insights from their planning data in order to make informed decisions. One listing in the Claude marketplace describes its connector as ideal for exactly these users. That connector is Pigment, which analyzes data from the user's Pigment workspace without the user leaving Claude.